**Two meanings of "host it ourselves"**

Yuki is drawing an architecture diagram for a surfboard shaper's design assistant. The shop has a rack of its own machines, and she wants to know which boxes in the diagram can move onto them: only the place where commands execute, or everything.

Claude Managed Agents (beta) has an option for each. An environment, the configuration for where sessions run, can use a self-hosted sandbox instead of the Anthropic-managed cloud sandbox. That puts execution on infrastructure the customer controls, and it is the option meant for compliance or data-residency requirements.

Moving everything is a separate offering, self-hosted Claude Managed Agents, which runs the whole Managed Agents service on the customer's own infrastructure.

If only the execution box moves, Yuki creates an environment with a self-hosted sandbox and starts sessions that reference it. Her organization must not have HIPAA readiness enabled to use such a sandbox.